The clinical-trial-protocol skill in the anthropics/healthcare repository generates preliminary trial protocols for both medical devices and drugs. Its Step 3, which writes the intervention details, includes quality checks that tell Claude to verify the content is specific to the intervention being studied. Two items cover this. One asks whether device versus drug terminology has been used correctly. The other asks whether the dose modifications section is appropriate for the intervention type.